**Q: Some files I send to Claude sit next to my script, and others sit wherever I run the command from. What's the right way to load each kind in ESM TypeScript?**

These two cases need two techniques in an ES module (ESM) project that uses the Claude API TypeScript SDK. For a file located relative to the current working directory (cwd), pass the bare relative path. For a file located relative to the script, compute the script's directory from `import.meta.url` first:

```typescript
// cwd-relative
const fromCwd = fs.readFileSync("./sample.png");

// script-relative
const here = path.dirname(fileURLToPath(import.meta.url));
const fromScriptDir = fs.readFileSync(path.join(here, "sample.png"));
```

Here `here` does the job that `__dirname` might otherwise do. Avoid `__dirname` and `__filename` themselves: both are undefined in ES modules, and using either throws a `ReferenceError` at runtime.